The Ashby plugin, according to its Claude marketplace listing, gives Claude users instant access to their ATS data once Ashby is connected to Claude. ATS stands for applicant tracking system. The listing names four kinds of data that this access includes: the pipeline, candidate profiles, open roles and applications.